The user's request, the earlier turns of the conversation, the system prompt and the names and descriptions of other Skills all draw on one shared space when Claude works on a task. That space is the context window, and any Agent Skill a developer writes occupies part of it too. This sharing is the reason to treat the context window as a public good while authoring an Agent Skill: the Skill's instructions are one tenant among several that Claude depends on.